**Batch-deleting emails in Zoom Mail would be an `email:delete:` scope, wouldn't it, since it deletes things?**

It is a `write` scope. The granular OAuth scopes reference in the Zoom plugin, in Anthropic's knowledge-work-plugins repository, lists batch delete of specified emails under `email:write:batch_delete_msgs`. Deleting a single existing email is the operation that uses `email:delete:msg`.

The other trash and batch message endpoints in Zoom Mail also use `write`. Moving an email to the TRASH folder uses `email:write:trash_msg`, moving it out of TRASH uses `email:write:untrash_msg`, and batch modify uses `email:write:batch_modify_msgs`. Each one is also listed with an `:admin` variant, for example `email:write:batch_delete_msgs:admin`.